**Changing a marketplace's default installation setting**

Installation settings control who can use an organization-owned plugin, and a Claude Enterprise organization can choose a default for a whole marketplace that it owns. That default is the only marketplace property the Plugins API lets you update, and leaving it out of the request is not allowed. With a `write:plugins` key, the Python SDK sends the value and gets the marketplace back:

```python
client = anthropic.Anthropic()

marketplace = client.organization.plugin_marketplaces.update(
    "marketplace_01Lp8uM5qS1yG6tV3aW4kQ7r",
    default_installation_preference="available",
)
print(marketplace.default_installation_preference)
```

The field is `default_installation_preference`, and the underlying endpoint is `POST /v1/organizations/plugin_marketplaces/{marketplace_id}`.